**Which failed Claude API requests to send again**

When the Claude API rejects a request with a status between 400 and 428, the Claude Cookbook's latency notebook gives up immediately. A status of 429 or higher, or a failed connection, earns another try after a 10-second pause, as long as tries remain. The Python SDK code decides in two steps inside an `except Exception as e` block: first the exception type, then the status range. The types that qualify are `anthropic.APIStatusError`, `anthropic.APIConnectionError` and `httpx2.TransportError`; `tries_left` counts down 2, 1, 0.

```python
retry = (anthropic.APIStatusError, anthropic.APIConnectionError, httpx2.TransportError)
if not isinstance(e, retry):
    raise
# Retry everything except a request the API rejects (400 to 428)
if not tries_left or 400 <= getattr(e, "status_code", 500) < 429:
    raise
time.sleep(10)
```